# Worked example: from ranked list to draft and call slots

Lead-triage is a skill in Anthropic's Small Business plugin, found in the GitHub repository `anthropics/knowledge-work-plugins`. Its happy-path example orders an owner's sample leads by priority score, measured against that owner's ideal customer profile (ICP), and then follows the top lead, Sarah Chen, through two further steps.

**Step 1: the offer.** The ranked list closes with two prompts, one for drafting follow-up emails and one for proposing call times, each for leads the owner selects:

```
Draft follow-ups for any of these? (e.g., "draft for 1 and 2")
Propose call slots? (e.g., "find times for Sarah and Marcus")
```

**Step 2: the follow-up email.** Sarah had asked about API limits, and the draft takes up that thread:

```
Subject: Re: API limits question

Hi Sarah,

Happy to answer the API limits question properly on a short call rather
than over email.

[Owner adds availability after booking]

Would that work?

[Owner name]
```

Two bracketed placeholders remain, one for the availability that the owner fills in after booking and one for the owner's name. The example marks the result "Draft shown. Not sent."

**Step 3: the calendar proposal.** Open 30-minute slots across the next 2 business days are listed:

```
Open 30-min slots (next 2 business days):
  • Thu Apr 25 · 10:00–10:30 AM
  • Thu Apr 25 · 2:00–2:30 PM
  • Fri Apr 26 · 9:00–9:30 AM

No events created — pick one and book it directly.
```

Nothing is added to the calendar at this step. Selecting one of the slots and booking it are left to the owner.